Her incident script closes the ticket as soon as the sign-out call returns 200, and a security engineer at a robotics company wonders whether that is too early. The programmer whose laptop disappeared was in the middle of signing in to Claude Code.

One more check follows `POST /v1/organizations/users/{user_id}/sign_out`, the beta Admin API endpoint for Claude Enterprise. She looks in the audit log export or the Activity Feed for a sign-in after the first request. If one appears, or if the person was signing in to an app such as Claude Code, as here, she sends the request again after 5 minutes. When the request cannot be sent, repeating the **Sign out everywhere** action in claude.ai organization settings replaces it.

The repeat also ends any session the member has started since, perhaps on a replacement machine, so she tells the programmer first.